Follow-up questions keep vanishing from a real estate valuation chatbot. A user asks something while a slow appraisal job runs, the developer tacks the text onto the last message, and it disappears once another result comes in.

The chatbot uses async tools on the Claude Messages API, where a slow call gets a `tool_result` with `status: "running"` first and its outcome later. It's built on the sample Python loop based on the tutorial "Build an async tool loop". That program sends one user message, at the start. Its `add_results` function, which puts tool results into `messages`, expects only results in the last message and rebuilds that message.

To accept more messages, store the user's text apart from the results. Then have `add_results` build each `user` message itself, placing the tool results first and the user's text after them.